After saving a copy of a designer's Claude data from her Mac, an administrator opens the result and tries to work out which folder holds what, and why one website's name ends in a number.

On macOS, the export script of the `claude-for-msft-365-install` plugin groups Claude Office add-in data by Office app first, because each app has its own sandbox and keeps separate history. Under an app such as `Excel`, the data is grouped by website, for example `pivot.claude.ai`. Inside are `claude-chat-history`, `claude-local-skills`, `claude-mcp-gateways`, `claude-memory` and `local-storage`. The last holds settings, sign-in credentials, and onboarding and terms flags, and on macOS it is per-origin.

The number is a non-default port, as in `addins.contoso.com_8443`. It stays in the name because `:8443` makes a different origin (`scheme://host:port`) and therefore a different store.